**No revocation feed for Claude Code self-hosted session tokens**

Later events in a session do not cut short the validity of its token, and Anthropic offers no published feed of revoked session tokens to consult. Checking happens offline, using the verification keys from Anthropic's JWKS endpoint, so a token that verifies keeps verifying up to the time in its `exp` claim. Credentials or access derived from it need limits that account for this. The behavior applies to the JWT in `CLAUDE_CODE_SESSION_ACCESS_TOKEN` in Claude Code self-hosted environments, which are in public beta for Team and Enterprise plans.